The disable skill in Legal Builder Hub, a Claude marketplace plugin for community legal skills, turns off a community skill that was installed through the hub. The skill's files are not removed. It is used when someone wants to quiet a community skill temporarily, with a request in the form "disable [skill]", or wants to stop that skill's hooks from firing.